A graduate student studying housing in Maryland has found that renters in one neighborhood struggle with costs, but cannot tell whether the area is unusual or typical. A number needs something to be compared with. Neighborhood Insights, a feature of Maryland Community Compass, provides both. The platform, offered free by the State of Maryland and available to add to Claude, supplies dozens of metrics at the census-tract level. Poverty, tenure, cost burden, rental vacancy, and permits are among them, and there are more. Alongside the tract figures come state and county medians for comparison. The student can ask Claude for the cost burden in the tract and set it beside the county median and the state median to see how the neighborhood compares at both scales.